**Q: Who signs off on new Core Maintainers in MCP? And is it the same for Community Moderators?**

The two roles have different approvers under SEP-2148, the Model Context Protocol's Contributor Ladder created 2026-01-15. Advancement to Core Maintainer, the role with final decision-making authority for MCP's technical direction, is approved by Lead Maintainers. A candidate is either nominated by a majority of Core Maintainers and then approved by Lead Maintainers, or appointed directly by Lead Maintainers.

Community Moderator, the role that receives Code of Conduct violations first, needs approval from 1 Core Maintainer or Lead Maintainer. A single Core Maintainer can therefore approve a Community Moderator, while a new Core Maintainer needs Lead Maintainer approval.